A technical writer keeps pointing Claude Code at long reference files by typing `@` followed by the file name. He would like the mention to act as a pointer, telling Claude where a file lives and leaving the reading to Claude, instead of handing over everything inside it.

Claude Code 2.1.299 added the `CLAUDE_CODE_DISABLE_FILE_MENTIONS` environment variable for this. With it, Claude gets the paths of `@` file mentions and not the files' contents. The files remain reachable, because Claude receives those paths in order to read them with its file tools. The writer types his mentions the same way as before; what changes is whether the path or the contents reach Claude with the prompt. He sets the variable in the environment where he runs Claude Code.